An organization that is not ready to change its ways of working will get little impact even from a strong agent, according to Anthropic's forward deployed engineers. Teams willing to adopt new ways of working are therefore a condition for starting a build. So are an executive sponsor able to unblock, an engineer able to build and deploy connectors, subject matter experts with review time set aside each week, and a business DRI empowered to settle disputed cases. Together these form the "people" item of the readiness checkpoint in the engineers' agent playbook.